**Comparison: insurance, force majeure and payment terms in review-contract**

Among the clause categories that the review-contract skill of the Legal Productivity Plugin (in anthropics/knowledge-work-plugins) covers at minimum, three are insurance, force majeure and payment terms. Their key review points do not overlap with one another.

Insurance has three points: coverage requirements, minimums and evidence of coverage. Force majeure also has three: scope, notification and termination rights. Payment terms has four: net terms, late fees, taxes and price escalation.

Set against other categories in the skill, force majeure shares the most vocabulary:

- **Scope** is also a review point for indemnification, for confidentiality, and for representations and warranties.
- **Notification** has a counterpart in data protection, where the point is breach notification.
- **Termination rights** sits beside the separate term and termination category, which covers duration, renewal, termination for convenience, termination for cause and wind-down.

None of the three carries the "mutual vs. unilateral" point, which the skill lists only for limitation of liability and indemnification.

The handling is the same for all three. The skill has Claude read the entire contract before flagging any issue, because clauses interact with each other. Each clause is assessed against the organization's negotiation playbook, or generic standards where no playbook is used, and marked as present, absent or unusual.